# Team member or Owner: who does what when preparing Claude Tag for the On-Call Kit

Anthropic's On-Call Kit (anthropics/oncall-kit on GitHub) ships a file named TAG-SETUP.md that prepares Claude Tag, the @Claude presence in Slack channels, for use with the kit. The file separates the tasks a team member can handle alone from those reserved for the Claude org Owner, and supplies a message to send that Owner. The work belongs before the kit's setup Phase 4, and Phase 0 gives a reminder.

| Team member, no admin needed | Owner of the Claude organization only |
|---|---|
| Run `/invite @Claude` in the on-call channel and in each alert channel to be watched | Pair the Slack workspace with the Claude organization |
| Create, list, edit and disable routines in the channel | Create Claude Tag's identity and access bundle |
| Ask `@Claude what can you access from this channel?` | Attach connections |
| Click **Configure** in the footer of any Claude reply to see what it can reach | Scope the bundle to the on-call channel, and to the workspace if desired |
| Ask "what routines are set up here?" | Fund the usage balance and set a spend limit for the pilot |

The access bundle in the right-hand column is the set of service-account credentials that belongs to Claude Tag's identity.

Each column carries a condition. Inviting @Claude works once the app is installed in the Slack workspace. The Owner's steps take place at claude.ai/admin-settings/claude-tag, and the Owner role is required there: someone with the Admin role can view the setup but cannot complete it.